With four developers and a long backlog, a startup founder must decide whether to spend a quarter perfecting her AI agents for the model she has today. Austin Ray, a Staff Software Engineer at Ramp, gave his view of this trade-off during Ramp's Office Hours conversation with Boris Cherny, the creator of Claude Code. He called building for future models "a velocity bet in a lot of ways."

Ray's reasoning was that the things a team would put in place to make agents work really well now are going to become technical debt really quickly, and that this debt slows the team down. If the team aims a little further into the future, or sometimes a lot further, it will make it further with the resources it has. For the founder, Ray's bet would mean pointing her four developers at what later models can use.